A photographer building her own portfolio has two arrangements to make: a gallery of cards that must line up both across and down, and a set of cards that only needs to flow onto a new line when space runs out. She is unsure which layout method suits each.

Anthropic's article "Build responsive web layouts" separates the two by dimension. CSS Grid works better for two-dimensional layouts that need precise control over both rows and columns. It fits cards that must align in both directions, or items that should automatically fill available space with `auto-fit` and `minmax()`. That describes her gallery.

Flexbox excels at one-dimensional layouts, where cards should wrap naturally based on available width, which describes her second set. The article adds that Claude can analyze specific layout requirements and recommend which approach fits the design constraints.